**myiDecide Builder (Claude marketplace plugin)**

myiDecide Builder is a plugin listed in the Claude marketplace and made by iDecide Interactive. Its job is to build and edit interactive myiDecide presentations, and it does this work directly in the myiDecide Builder, the tool whose name the plugin shares. The listing names five areas that the plugin covers: the script, bespoke slide design, stock video, narration and menu wiring.